**I'm new to Zoom integrations. Beyond retrying on errors, what habits keep an app away from the API rate limits?**

The partner-built Zoom plugin in Anthropic's knowledge-work-plugins repository has a rate-limiting guide that names five best practices for easing pressure on Zoom's limits. First, cache GET responses so repeated reads don't each cost a call. Second, receive webhook events instead of polling for changes. Third, use list endpoints with pagination rather than fetching records one at a time. Fourth, spread bulk creates, such as meeting creation, across several users. Fifth, use QSS, a push-based feed, for Quality of Service data. Four of them cut the number of calls you make, while spreading creates addresses the per-user daily cap.